**Permission rules in Claude Code**

Permission rules decide what Claude is allowed to run, read and fetch in Claude Code. They are grouped into `allow`, `ask` and `deny` lists, as in this `.claude/settings.json`:

```json
{
  "permissions": {
    "allow": ["Bash(pnpm tsc --noEmit)"],
    "ask": ["Bash(git push *)"],
    "deny": ["Read(./.env)", "Read(./.env.local)", "Read(./secrets/**)"]
  }
}
```

`deny` rules hold in every permission mode, auto and `bypassPermissions` included, which makes `deny` the right list for a rule against reading `.env`.